Rosa runs the website for a small tutoring business and wants students to attend video lessons without leaving her site. She has found two code samples that begin in completely different ways and cannot tell which one fits her page.

The zoom-meeting-sdk-web skill, part of the partner-built Zoom plugin in Anthropic's knowledge-work-plugins repository, separates the two options of the Zoom Meeting SDK for Web by their entry object. Client View, the full-page option with the familiar Zoom UI, is driven through the `ZoomMtg` object. Component View, the option that embeds in part of a page, starts from a client created with `ZoomMtgEmbedded.createClient()`:

```ts
import ZoomMtgEmbedded from '@zoom/meetingsdk/embedded';

const client = ZoomMtgEmbedded.createClient();
```

A sample that calls methods on `ZoomMtg` is therefore Client View code, and one that calls `createClient()` is Component View code. Because Rosa wants the meeting inside her page, she follows the second.